Before a colleague adds a new analytics helper to Claude, Deepa, who looks after tooling at a travel agency, wants to note down which outside address it talks to and what that piece is called.

For Google Analytics Skills by PaidSync.ai, a plugin in the Claude marketplace, the answer appears under "What's included" on its page. The plugin bundles one connector, listed as Paidsync, and that connector connects to `mcp.paidsync.ai`.

This connector is the route for live work. The plugin's Google Analytics 4 (GA4) skills can operate live through it, or they can work from GA4 exports. Deepa's note would read: plugin Google Analytics Skills by PaidSync.ai, connector Paidsync, host `mcp.paidsync.ai`. She could add that, according to the listing, the skills ask for approval before any change.